# Troubleshooting async tools on the Claude Messages API

With async tools, an application answers a slow custom tool call with `status: "running"` and sends the real result later, while Claude keeps working or calls the `wait` tool. The entries below assume an agent running `claude-opus-5-6` with an async `run_tests` tool.

### A 400 error appears after a tool was dropped from `tools`

**Cause:** `run_tests` had an async call earlier in the conversation, and a later request omitted its definition. The requirement doesn't lapse when the call finishes.

**Fix:** Include the definition in all subsequent requests of that conversation.

### The tool must be retired, but its definition has to stay

**Fix:** Leave the definition in place and withdraw the custom tool with a `tool_removal` block. That block belongs to mid-conversation tool changes, a beta feature. If your model lacks mid-conversation tool changes, respond to each further call with a result whose `status` is `failed` and whose text says the tool is no longer available.

### The user asked a question and never saw an answer

**Cause:** The question was sent while Claude was calling tools other than `wait`. Anthropic's recommended instruction to reply to the user is appended to the answer to a `wait` call. Without such an answer it has nowhere to go, and the reply often doesn't get through.

**Fix:** Where a delay is acceptable, keep the message on your side until a response calls only `wait` or ends the turn.

### A response has a `wait` call but no `text` block before it

**Cause:** This is known behavior. What Claude writes before calling `wait` doesn't always arrive at the application as a `text` block.